Organization roles on Claude Platform decide whether a member reaches workspaces automatically. Workspaces are the divisions that separate an organization's projects, environments or teams. Organization admins receive the Workspace Admin role in all workspaces without any assignment. Organization billing members automatically receive the Workspace Billing role. Members whose organization role is user or developer have to be added to each workspace manually. The default workspace has no member list of its own, because access to it follows the organization role.